**One company, several ways to prove identity to the Claude API**

A ski resort's engineering lead is listing everything that will call Claude this winter, including a guest-facing iPhone app for trail questions. She has assumed that one secret string pasted everywhere is the only way in.

Claude Platform offers four authentication approaches to compare: API keys, App Attest, Workload Identity Federation, and CLI sign-in. Each caller on her list should be weighed against all four.

For the iPhone app, App Attest fits. It authenticates iOS and macOS apps that call the Claude API at `api.anthropic.com` directly from the device, and the app ships no API key. Apps use it through the Claude for Foundation Models Swift package, which is in beta, requires the OS 27 betas, and might change its APIs. App Attest needs a physical device with a Secure Enclave, so her team authenticates with an API key while developing in the Simulator.